`destination_confirmed` is a boolean on the Compliance API's `claude_file_exported` activity, set when `export_destination` is "connector" (a connector is an MCP server). It states whether the destination confirmed receiving the entire file. False must be read carefully: it means only that confirmation of the whole file never came. Some or all of the file was still sent, and the destination may have kept what it got.